A scheduled run of a Claude Managed Agents deployment may begin slightly later than the timestamp shown for it. The Anthropic Terraform provider's documentation explains why: "Each fire is offset by a small per-schedule jitter, so a run will actually start at or shortly after its listed time." The listed times in question are those that the `anthropic_beta_deployments` data source returns in the cron schedule's `upcoming_runs_at` attribute.